**Q: Half our developers are on Windows. How do we roll out the Claude Code HIPAA settings example for them?**

Plan for two copies, and decide where each goes before you edit. Claude Code's sandbox can't run on native Windows or WSL1, so the example's `sandbox.failIfUnavailable` setting makes Claude Code exit at startup in those environments.

For terminal use, run the terminal in WSL2 and put the full settings file inside the distribution. For the Code tab of Claude Desktop and for Cowork, make a copy without the `sandbox` block and deploy it here:

```
C:\Program Files\ClaudeCode\managed-settings.json
```

The file in question is `settings-hipaa.json` from the anthropics/claude-code repository, which is deployed under the name `managed-settings.json`.